**Test plan: the tool-result handler of a Claude API integration**

*Component under test.* The handler receives a Claude API response, finds each `tool_use` block (Claude's request to run a user-defined tool), runs the tool and builds the `tool_result` content that goes back. The example application manages a greenhouse with `claude-opus-5-6` and has the tools `read_sensor` and `run_soil_report`.

**Case A: four sensor reads in one response.**
Input: a response that asks for `read_sensor` four times.
Expected: all four calls are handled before any new request is sent, and exactly one `user` message is produced, containing four results. The test fails if the results are split across messages or if one is missing.

**Case B: a sensor is offline.**
Input: `read_sensor` raises an error for bay 3.
Expected: that result sets `"is_error": true` and explains the failure, for example "Sensor in bay 3 is not responding". An empty or vague message fails the test. The wording matters because Claude, Claude Opus 5.6 in this application, typically acknowledges the error and then changes its approach or asks for clarification.

**Case C: success and failure together.**
Input: two calls, one of which fails.
Expected: both results share the single `user` message, and only the failed one carries the error flag.

**Case D: a slow call, with async tools only.**
Input: `read_sensor` and `run_soil_report` in one response, where the report takes a long time.
Expected: the `user` message holds the sensor reading and a running result for the report. A later message delivers the report's outcome. Skip this case in builds that do not use async tools.